**Okay, so I'm going through what Replicant MCP offers for poking at an app's screens. I think there are three UI tools, and then a couple of extras with odd names. Have I got that right?**

You have. The UI tools in Replicant MCP, the Android MCP server plugin in the Claude marketplace, are ui-query, ui-action and ui-capture. The plugin's listing says that it automates UI interactions through accessibility services and that it captures screenshots. The two extras are named cache and rtfm, and unlike the other tools they have no ui-, adb-, emulator- or gradle- prefix. These five count toward the 14 tools that the server provides for Android development with Claude.